**`$ANTHROPIC_BASE_URL` with self-hosted Claude Managed Agents**

`$ANTHROPIC_BASE_URL` is the base address for requests to your self-hosted Claude Managed Agents server. Whenever you adapt an example request, such as one that archives a session or updates its tools, direct it to this variable and not to `https://api.anthropic.com`. A request aimed at the Anthropic address carries your credentials with it, so your single sign-on token or your server's API key goes to Anthropic.